Users of Kwame's interview-practice bot type quickly, and each reply launches a new thread to summarize the conversation. His logs show three summarizing jobs running at once for the same session.

The instant compaction class in the Claude Cookbook recipe "Session memory compaction" (Anthropic Python SDK, `claude-sonnet-4-6`) permits one background update of its summary, the session memory, at a time. `_trigger_background_update` skips the request when the previous thread is still alive:

```python
def _trigger_background_update(self):
    if self._update_thread is not None and self._update_thread.is_alive():
        return
    messages_snapshot = self.messages.copy()
    snapshot_index = len(messages_snapshot)
    current_tokens = self.current_context_window_tokens
    self._update_thread = threading.Thread(
        target=self._background_memory_update,
        args=(messages_snapshot, snapshot_index, current_tokens),
        daemon=True,
    )
    self._update_thread.start()
```

When no thread is running, the method copies the message list, records the copy's length and the current token count, and passes all three to `_background_memory_update`, the method that builds the summary. Setting `daemon=True` means background work does not prevent Kwame's program from exiting.